Kwame administers Claude in Slack for a retailer. The on-call and infrastructure channels need Claude to query Datadog, while the marketing channels have no use for it. All of them run on the same shared setup, so a key placed in that setup would reach every one.

Claude Tag handles this with a connector inside a bundle. A connector holds a system Claude can reach and the credential for it, and bundles are managed under **Claude's access** in the Claude Tag admin settings. A connector in a bundle travels with that bundle, so Kwame chooses channel by channel which sessions can use the credential. He puts the Datadog connector in a bundle and gives that bundle to the two engineering channels only. An environment variable couldn't do this safely, because every session on the environment reads it and Claude can print it.